The Claude Code routine fire endpoint, `POST https://api.anthropic.com/v1/claude_code/routines/{routine_id}/fire`, is typically called by software that needs to start a Claude Code session programmatically. Its usual callers are alerting systems, CI pipelines, and internal tools. Each call begins a new run of an existing routine, which is a saved configuration of a prompt, repositories, and connectors in Claude Code on the web. The endpoint is experimental.